An email that a business owner pastes in as text comes without its attachment, so a bill's PDF is missing when the item moves to a skill such as `ap-processor`. Anthropic's Small Business plugin handles this with two instructions to Claude: hand over all of the pasted text, unchanged from how the owner supplied it, and state plainly that the attachment is absent. Both apply to pasted mode in the inbox-manager skill.